Product managers for a car-rental support assistant want to open transcripts themselves, and the quick idea is to grant them read access to the whole S3 bucket. That grant is too wide for an Enterprise Frontier Safeguards (EFS) customer-held bucket on Claude Platform, since the KMS key protecting transcripts also encrypts the retained data. They should have no S3 grant on other folders.

The permissions go in the users' own IAM policies, with no change to what the Terraform setup file created:

- `s3:GetObject` under `transcripts/`, `review-cases/`, `review-responses/`, `review-summaries/` and `review-notices/`
- `s3:ListBucket`, restricted to those folders through an `s3:prefix` condition
- `kms:Decrypt` on the key

Reading a file's earlier versions takes two more actions, `s3:GetObjectVersion` and `s3:ListBucketVersions`, under the same limits.